**Our admin panel shows "Connection ended by this request" on any 200 from Claude's revoke call. Good enough?**

The status code alone can't support that message. The Claude Platform OAuth (beta) revocation endpoint returns HTTP 200 along with the IDs of the connections that the request ended:

```json
{
  "revoked_connection_ids": ["ocon_01HV9Z"]
}
```

Show the message only when the ID is in `revoked_connection_ids`. The list can be empty on a 200, in three situations: the token or ID is unknown or belongs to another app, the connection had already ended, or the request ended a token but no connection. The response doesn't say which one applies, so an empty list can mean "already disconnected" as well as "wrong ID."